**Our calls go to `claude.googleapis.com`. I've been hunting for a separate logging page that names the audit log types and can't find one. Where should I look?**

That host means you're on Claude Models on Google Cloud (Anthropic managed), the offering where Anthropic operates the Claude API through your Google Cloud project. Its audit log types are documented together with its IAM permissions and roles, in one reference:

https://platform.claude.com/docs/en/api/claude-models-on-google-cloud-anthropic-managed-iam-permissions

The title mentions only IAM permissions, so the page is easy to skip when you're searching for logging. It is specific to the Anthropic managed offering. Requests sent to an Agent Platform host such as `aiplatform.googleapis.com` belong to the other offering, Claude Models on Google Cloud (Google managed).